Luis runs a small dashboard for a design studio that lists each capability uploaded for Claude, its title and its newest revision. He had been storing revisions under a Unix timestamp, and after an SDK upgrade his Go build failed on the title field and on that timestamp.

These fields belong to the beta Skills service, and version 1.68.0 (2026-08-27) of the Anthropic Go SDK changed them:

```text
BetaSkill:          DisplayTitle  -> DisplayName
BetaSkillNewParams: DisplayTitle  -> DisplayName
BetaSkill:          LatestVersion -> LatestVersionID
BetaSkillVersion:   Version (Unix timestamp) removed
```

`BetaSkill` is the Skill object, `BetaSkillNewParams` holds the parameters for creating one, and `BetaSkillVersion` is one version of a Skill. The release made a version addressed by its `ID`, a value that begins with `skver_`. Luis renames the two fields, updates his creation code, and keys his stored revisions on `ID` instead of the timestamp.